**Q: Building a webhook receiver for Claude Managed Agents. Which field of the session create call takes my callback URL, and will the POST body contain everything I need?**

The endpoint is registered in the Console, so that is where your URL goes. Once it's registered, Managed Agents (in beta) notifies your application of session state changes, and you don't have to poll for them.

As for the body, expect a thin payload. It serves as a notification, and your receiver fetches the details from the API afterwards. A handler therefore has two jobs: verify each delivery with HMAC, a keyed signature check, and then make the follow-up fetch for the full information about the change.